# Forum thread: "I pressed Stop, but my workflow run never ended"

**Question.** My PHP app uses Claude Managed Agents (beta), and the agent has dynamic workflows turned on. The Stop button sends `user.interrupt`. I expected that to finish the workflow run too. I also can't tell which threads belong to the run.

**Accepted answer.** `user.interrupt` stops the agent while it runs, and it ends no workflow run. Your button works as designed.

To identify the run's threads, read `session.thread_created`. For a thread that belongs to a workflow run, `workflow_run_id` holds the run's ID, and for any other thread it is `null`. In PHP the field is spelled `workflowRunID`. Watch the capitals if you borrow code: Java has `workflowRunId`, while C# and Go have `WorkflowRunID`. You don't need to clean these threads up, since the server archives a workflow run's threads itself.

**Follow-up.** Where do I see news about the run?

**Reply.** On the session's stream. With dynamic workflows on, `workflow_run.*` events arrive there. Persisted event types are named `{domain}.{action}`, so `workflow_run` is a domain alongside `user`, `agent` and `session`. Only the stream-only event deltas break that pattern.

**Follow-up.** Do I need a second connection to watch the other agents in a multiagent session?

**Reply.** Not for their status changes, because child-thread transitions are cross-posted to the primary thread's stream. Messages show up there as well. `agent.thread_message_sent` on the primary stream is a task or follow-up going out from the agent that the session runs. `agent.thread_message_received` is a report or question coming back to it from another agent.